**Moving MCP tool settings from the server definition to `tools`**

Allowlisting, denylisting and per-tool configuration for Claude's beta MCP connector are expressed in the `tools` array of a Messages API request, through MCPToolset objects that refer to a Model Context Protocol (MCP) server by name. Older code put such settings inside the `mcp_servers` entry:

```json
"tool_configuration": { "enabled": true, "allowed_tools": ["tool1"] }
```

After migration that field leaves the server definition, and `tools` gains this entry:

```json
{
  "type": "mcp_toolset",
  "mcp_server_name": "example-mcp",
  "default_config": { "enabled": false },
  "configs": { "tool1": { "enabled": true } }
}
```

The beta header changes too, from the deprecated `mcp-client-2025-04-04` to `mcp-client-2025-11-20`.